A team that wants Claude to read a spreadsheet, look at calendar events, or open documents and email from inside a channel needs an admin to connect Google Drive, Google Calendar, or Gmail to Claude Tag. The reading works in every channel where that connector is turned on. Access does not run on the credential of the person asking, because a Claude Tag Google connector gives Claude a credential of its own.